`ant auth login --profile admin --admin` has an effect beyond the terminal that runs it: `admin` becomes the active profile of the `ant` CLI for Claude Platform, and your other shells use it too. Until you switch back, clients in those shells that rely on the active profile can run as an admin, able to make changes across the organization. In the shell where `ANTHROPIC_AUTH_TOKEN` is exported and `ANTHROPIC_API_KEY` is unset, the SDK and the CLI send the exported token on every call regardless of the active profile. Keep a shell for administration and clean up when finished.